Source Quality is the third step of the `/research` slash command in the research-agent demo from Anthropic's claude-agent-sdk-demos repository. It gives Claude three instructions. The first is to prioritize academic papers, official docs and reputable news. The second is to cross-reference claims from multiple sources, and the third is to note any conflicting information.